**Q: `InitSDK` returns `SDKERR_INTERNAL_ERROR` on Windows. Zoom Meeting SDK. What do I check?**

Two causes are given for this in the Zoom plugin's Meeting SDK Windows reference, part of Anthropic's knowledge-work-plugins repository: invalid SDK initialization parameters or missing DLLs. There are three things to check. Make sure all of the SDK DLLs sit in the same directory as your .exe. Confirm that the values in `InitParam`, the structure holding the SDK's initialization settings, are valid. Finally, ensure that its `strWebDomain` field, a `const wchar_t*`, is set to "https://zoom.us".